Sofia looks after cloud accounts at a logistics company where one team builds on Amazon's platform and another on Google's. Both teams want an AI coding step in their GitHub workflows, and she has been asked how each one signs in to its provider.

The Claude Code base action in anthropics/claude-code-action uses OIDC authentication for both cloud providers, and an input turns each one on. For AWS Bedrock, the setting is:

```yaml
use_bedrock: true
```

For Google Vertex AI, it is:

```yaml
use_vertex: true
```

OIDC authentication applies when the matching input is set to true. This differs from the action's default provider, the Anthropic API, which requires an API key through the `anthropic_api_key` input. Sofia can tell the Amazon team to set `use_bedrock: true` and the Google team to set `use_vertex: true`.